**Screening two client libraries before storing their keys**

A drone-survey company wants its agent to use two tools without ever handling the real keys. One uploads imagery with AWS SigV4-signed requests. The other checks at launch that its key has the expected prefix and length.

Both are poor matches for an `environment_variable` vault credential in Claude Managed Agents (beta). With this type, the sandbox contains an opaque placeholder, and the real secret is substituted only at egress, when the request leaves. Any work done on the secret inside the sandbox is done on the placeholder.

The uploader would compute its signature from the placeholder, so the signature would be invalid. The second tool might reject the placeholder during its startup format check. Before configuring one of these credentials, confirm that the client sends the secret verbatim in an outbound request, in a location that `injection_location` enables.